**If `call_tool` raises `MCPError`, I figure the sensible move is to abort the query and show the user an error. Does the Python MCP tutorial do that?**

No. The Python "Build an MCP client" tutorial treats a rejected call as the model's mistake to correct. It catches `MCPError` and sends Claude a failed `tool_result` instead of ending the query. Skipping the result isn't an option either, because every `tool_use` block needs a matching result.

```python
tool_results = []
for tool_use in (content for content in response.content if content.type == "tool_use"):
    try:
        result = await self.client.call_tool(tool_use.name, tool_use.input)
    except MCPError as error:
        tool_results.append(
            {
                "type": "tool_result",
                "tool_use_id": tool_use.id,
                "content": f"Tool call {tool_use.name} failed: {error}",
                "is_error": True,
            }
        )
        continue
    # ... convert result and append its tool_result ...
```

`tool_use_id` links the failure to Claude's request, and `"is_error": True` marks it as failed. `MCPError` is imported from `mcp`.